`/v1/organizations/spend_limits/{spend_limit_id}` addresses one spend limit in the Claude API's beta Spend Limits endpoints, with `{spend_limit_id}` standing for that limit's ID. The path accepts `GET`, the Get Spend Limit operation, which retrieves the spend limit by ID. It also accepts `DELETE`, the Delete Spend Limit operation, which deletes that spend limit.

```
GET    /v1/organizations/spend_limits/{spend_limit_id}
DELETE /v1/organizations/spend_limits/{spend_limit_id}
```